`GET /v1/organizations/webhooks`, the beta Claude API call for listing organization webhook endpoints, returns four top-level fields. `data` is an array of `BetaOrganizationWebhookEndpoint` objects for the current page, and `has_more` is a boolean that says whether more endpoints follow in list order. `first_id` and `last_id` are each an optional string or null, giving the first and last IDs in `data`. Requests require `anthropic-beta: webhooks-2026-10-07`. In this shortened response, each endpoint shows only its `id`:

```json
{
  "data": [{ "id": "id" }],
  "has_more": true,
  "first_id": "first_id",
  "last_id": "last_id"
}
```